Amara, an executive assistant, asked Claude in a conversation to prepare a calendar briefing every morning. Reviewing the first result, she noticed that Claude had used her connected tools without stopping for permission, and she wants to be asked.

The cause is the approval mode of her scheduled task, the Claude Cowork feature for recurring work. Tasks that Claude creates for a person start in Auto if the organization allows it. The October 1 changelog recorded that the runs of these tasks used tools without asking first. To switch to Manual, Amara edits the task: she opens it from **Scheduled** and changes its approval mode.

The labels differ in the legacy interface, where the message box shows **Chat** and **Cowork**. There, Manual is named **Manually approve** and Auto is named **Automatically approve**, so Amara would select **Manually approve**.